HIPAA eligibility does not vary from one part of Claude Managed Agents to another, because a single answer covers every sub-feature: not eligible. Webhooks, which deliver event notifications such as `session.status_terminated` and are in beta on the Claude API and Claude Platform on AWS, are one of those sub-features. They share the HIPAA status of Managed Agents as a whole.